List Session Thread Events, the beta endpoint that returns a Managed Agents thread's events, is available on Google Cloud (Anthropic managed) at `claude.googleapis.com`. The project and workspace are part of the URL, and the bearer token comes from `gcloud`:

```bash
curl https://claude.googleapis.com/v1/projects/$ANTHROPIC_GOOGLE_CLOUD_PROJECT/locations/global/workspaces/$ANTHROPIC_GOOGLE_CLOUD_WORKSPACE_ID/invoke/v1/sessions/$SESSION_ID/threads/$THREAD_ID/events \
    -H 'anthropic-version: 2026-10-21' \
    -H 'anthropic-beta: managed-agents-2026-04-01' \
    -H "Authorization: Bearer $(gcloud auth application-default print-access-token)"
```

The location segment in this URL is `global`.